**Smallest valid Safety Case response**

*Which fields can I skip when responding?*

That depends on your finding. A response request in the Safety Cases API (beta) has three fields:

- `determination` is always required. It is `violation` or `no_violation`, and it judges the Safety Case as a whole.
- `policy_categories` is required when the determination is `violation`.
- `verdicts`, for judging messages separately, is optional.

A finding of no violation therefore needs only one field, as in this Python SDK call:

```python
import os
import anthropic

client = anthropic.Anthropic(api_key=os.environ["ANTHROPIC_ADMIN_KEY"])

case = client.beta.compliance.review.cases.respond(
    "rvc_01Hq3Zt8KpWv5NcR2yLbXs7D",
    determination="no_violation",
)
```

Sending `verdicts` doesn't replace `determination`. Either finding closes the Safety Case, and you can't change the response afterwards.